**Trying for the original model again after a fallback**

To keep asking for your originally requested model after server-side fallback interrupted a Claude API message thread (beta), accept that the replacement thread is stored only when that model actually answers. Each further answer from a fallback model means another create request with the whole conversation on the following turn. Under sticky routing, where create requests might skip to the fallback model, this might happen on every turn. The request for this route is the same one again: a create request with identical `model`, `fallbacks` and other parameters, matching what the SDK thread helper sends.